**`CLAUDE_CODE_DISABLE_CLAUDE_MDS`**

`CLAUDE_CODE_DISABLE_CLAUDE_MDS` controls whether Claude Code loads CLAUDE.md memory files into context. Setting this environment variable to `1` prevents all of them from loading. The effect is not limited to one scope: user memory files, project memory files and auto memory files are all left out. Exported in a shell before launch, the value lasts for that terminal session.

```bash
export CLAUDE_CODE_DISABLE_CLAUDE_MDS="1"
claude
```